**The Wrike plugin for Claude: an overview**

Wrike appears as a plugin in the Claude marketplace, at claude.com/marketplace/plugins/wrike, under the tagline "Manage, update and move work forward from Claude". The plugin connects Claude to a user's Wrike workspace, so that the user can plan, prioritise, update and track work directly from Claude.

The listing describes the plugin as a way to turn a conversation into shared work. It says chats can become projects, tasks and timelines that a team can see and execute. It also says a user can pull in meeting notes, assign owners and set due dates, "all without switching tools".

These abilities rest on tools, the named operations that the plugin offers. The marketplace page lists 24 of them by name. Between them they cover items, comments, users, the inbox, approvals, workflows, custom item types and fields, spaces, attachments, blueprints and request forms. The word "item" recurs throughout the names, attached to tasks as well as to projects and folders.

Four tools relate most closely to the claim about turning chats into projects and tasks, because they create or change Wrike items:

- `create_project_folder_item` is named for creating a project or folder item.
- `create_task_item` is named for creating a task.
- `update_items` is named for changing items that exist.
- `add_attachments_to_item` is named for attaching material to an item.

The remaining twenty tools deal with finding and reading work, with comments, people and approvals, with custom types, fields and workflows, and with blueprints and request forms.